**`destination_id` path parameter**

`destination_id` is the only path parameter of the Claude API's List Telemetry Destination Workspaces endpoint. It is a string holding the ID of the telemetry destination whose workspace list is being read, and that ID has the form `tdst_...`. It goes between `telemetry_destinations` and `workspaces` in the URL:

```
GET /v1/organizations/telemetry_destinations/{destination_id}/workspaces
```